**Q: My Claude export has multiple ZIP files. Can I extract them all into one directory to keep things tidy?**

Don't do that. When a Claude data export is large, the list of artifacts may be divided among several ZIP files, and the parts may overwrite each other if they're unpacked in the same place.

Give every ZIP file a folder of its own instead. With three ZIP files, for example, create three separate folders and unzip one file into each. If you've already extracted everything into one directory, unzip the files again into separate folders so that no part of the artifact list is replaced by another.